Connecting a Claude Code plugin to a hosted service, needing OAuth, using an official Model Context Protocol (MCP) server such as Asana or GitHub, or wanting automatic reconnection all lead to SSE (Server-Sent Events) in the plugin-dev toolkit's recommendations. Shipping the server with the plugin, working with file systems or local databases, needing the lowest latency, or running local tools and custom servers lead instead to stdio (standard input/output).